**Failing your approved criteria isn't the end of the ZDR check**

A customer who misses the criteria Anthropic approved in writing for your company still gets a second look: check that customer against Anthropic's eligibility list. Keep a record of which criteria you applied, on what date and with what outcome. This process decides who can receive zero data retention (ZDR) on certain Claude Platform models, given a direct agreement with you. For customers who do satisfy the criteria, the type to set when marking them is `policy`.